Before a possible flaw is listed in the report, verifier agents have to confirm it, and only then is it called a finding. One step earlier it is a candidate, put to a vote of two or three verifiers in the Panel stage. At the very start it is a lead: a researcher agent has pointed to a spot in the code. This sequence of lead, candidate and finding is how a Claude Security scan handles suspected flaws, and the findings appear only at the scan's end.